The Excel Output Spec of the tabular-review skill, in the corporate-legal plugin of anthropics/claude-for-legal, tells Claude not to write a confidence percentage column in the workbook. Its stated reason is that such a column is "not information." The signal, in the spec's view, is each cell's state (`answered`, `unclear`, `needs_review` or `not_present`) together with the quote that supports it.